Priya is building a prototype for a logistics startup. It needs a relational database, a message stream for delivery events and a search index, and she would rather not install and run each of those servers herself. She already works with Claude and wonders whether she can get them from there.

The Aiven plugin, listed in the Claude plugin marketplace on claude.com, is aimed at this kind of need. Its listing says it lets users deploy managed PostgreSQL, Kafka, OpenSearch, ClickHouse and other databases, streaming and apps through Aiven. Three of those names match her list: PostgreSQL for the relational data, Kafka for the event stream and OpenSearch for search. To get it, Priya opens the plugin's page at claude.com/marketplace/plugins/aiven and uses the "Add to Claude" button, which opens in a new tab.